# Before and after: reworking a ticket search tool for programmatic calling

A support team wants Claude to call `search_tickets` from Python code in a code execution container, using programmatic tool calling on Claude Platform (`code_execution_20260120` or later). In this mode Claude deserializes the result in code, which changes what a good result looks like.

**Before.** The description reads "Searches tickets," and the tool returns a paragraph of prose per ticket along with its full history. A script has no documented structure to parse, and most of the payload is unnecessary.

**After.** The description spells out the JSON structure and field types: "Returns a JSON array of objects with `id` (string), `status` (string) and `age_days` (integer)." The result is machine-readable and limited to what is needed, which keeps processing overhead down:

```json
{
  "type": "tool_result",
  "tool_use_id": "toolu_01",
  "content": "[{\"id\": \"T-7\", \"status\": \"open\", \"age_days\": 12}]"
}
```

Code in the container can now reduce a long list to one line:

```python
tickets = json.loads(await search_tickets({"status": "open"}))
stale = [t for t in tickets if t["age_days"] > 10]
print(f"{len(stale)} stale tickets")
```

This is the situation that rewards the feature: a large result filtered or aggregated before it reaches Claude's context. If searches returned only a row or two and happened rarely, especially on a first turn, container and script overhead could exceed the savings.

One more change concerns safety. If the team later adds customer-written subjects to the output, those values are user input arriving as a string, which may contain code or executable commands. The tool should validate them before returning, since anything interpreted or run as code carries an injection risk.